The Managed Agents: Sentry Autofix quickstart, which fixes production errors by pull request with Claude Managed Agents, is set up in Claude Code with Sentry's Agent Plugin. The project, part of Anthropic's claude-quickstarts repository, puts three limits around the agent. Credentials stay in a vault outside the sandbox, the sandbox has no route to the open internet, and each session has a hard spend cap.